A deputy general counsel reaches the end of a setup interview and can't recall whether he answered everything or let something scroll by. In the product-legal plugin from Anthropic's claude-for-legal repository, the cold-start-interview skill has Claude check for him before it writes the practice profile, the configuration that the plugin's commands read.

Claude reviews the interview and lists every question that was skipped or answered with a placeholder. It then says: "Before I write your configuration, here's what's still open: [list]. Want to fill any of these now, or leave them as placeholders?" It waits for his answer before writing.

The skill says the profile is never to be written with silent gaps. Every placeholder should be a deliberate user choice to skip, not a question that went past unanswered.